**Support conversation: "My progress bar can't find its phases"**

*Product: Claude Managed Agents (beta), dynamic workflows. A workflow run executes a program the agent wrote to run many agents in session threads.*

**Developer:** I asked my agent which of 300 contracts have a change-of-control clause. I want a bar per phase, filled as threads finish. Which thread field holds the phase?

**Engineer:** None does. No event or field links a thread to a phase, so drive the display from phase events.

**Developer:** Those have no name:

```json
{
  "type": "workflow_run.phase_started",
  "id": "sevt_01def...",
  "workflow_run_id": "wrun_01J8XkN5uT3vHpLqRfWdY2",
  "workflow_run_phase_id": "wrph_01Kd3a1f3",
  "processed_at": "2026-10-09T14:01:46Z"
}
```

**Engineer:** Names are in `phases` on `workflow_run.created`, the run's first event. There, `wrph_01Kd3a1f3` is "Read the contracts", and `wrph_01Kd3b7c9` is "Reconcile the findings" with a `null` description. Look up `workflow_run_phase_id` in that list, and handle a miss, because the API doesn't guarantee that the ID is listed.

**Developer:** What order should I expect?

**Engineer:** For this review, `workflow_run.created` comes first, then `workflow_run.status_running`. Phase events and `session.thread_created` events mark the work. `workflow_run.status_ended` brings `result: {"type": "completed"}`. The agent then answers, "41 of the 300 contracts have one," and `session.status_idle` arrives with `end_turn`.

**Developer:** Can I see the program behind those phases?

**Engineer:** Yes, once the run has ended and the session is `idle`. Send a `user.message` asking for it word for word and forbidding a new run, for example: "Print the workflow that you started the run with, word for word, in one code block. Do not start another run."